**How compaction, tool-result clearing and memory trade fidelity**

Agents built on the Claude API can keep their context window manageable with three techniques, and each gives up information in its own way. Lossiness among them runs along a spectrum instead of dividing them into "safe" and "unsafe."

*Tool-result clearing*, the `clear_tool_uses_20250919` edit, removes old tool outputs from the window and leaves the record of each call. Nothing is lost provided the tool can be called again: an agent that needs a cleared file simply reads it a second time. The condition matters. A result from an ephemeral API or an upload is not easily re-fetched, so clearing it is not lossless.

*Compaction*, the `compact_20260112` edit, replaces earlier turns with a summary. It does lose information, but under your control, because the summarizer prompt decides what survives. That holds whether you use the default prompt or write a custom one. Since specific details can be summarized away, compaction is worth skipping for sessions that stay under the context limit on their own. Those sessions would pay in fidelity for headroom they never use.

*The memory tool* has the agent write notes to persistent storage, such as files under `/memories`. Whatever is written is preserved without loss. The weak point comes earlier, at the moment of choosing: memory is only as good as the agent's judgment about what deserves saving.

Fidelity therefore depends on re-callable tools for clearing, on the prompt for compaction, and on the agent's selection for memory. A Claude Cookbook example of March 20, 2026 enabled the two edits with the betas `context-management-2025-06-27` and `compact-2026-01-12`.